A music-licensing marketplace already has Anthropic's go-ahead for its staff to use Claude with safety data kept in the company's own bucket. Its product manager assumes record labels on the marketplace can be given the same arrangement tomorrow.

Two different approvals are involved in Enterprise Frontier Safeguards (EFS). One lets a company use EFS itself, and the marketplace has that. Offering EFS to customers, which is in beta, needs Anthropic's approval as well.

The product manager should contact the marketplace's Anthropic account team to ask about it. A company without an account team goes to the Anthropic sales team at claude.com/contact-sales. A competitor starting from nothing would have one more step at the front: a company not yet approved to use EFS itself applies for EFS first.